Step 0 of tres-wallets-upload, the wallet onboarding skill in the TRES Finance plugin for Claude Code, has Claude ask what kind of wallet the user wants to add before doing anything else. Claude uses the `ask_user_input_v0` tool with this single-select question:

```
question: "What would you like to add to Tres?"
options:
  - "On-Chain Wallets (Ethereum, Solana, Bitcoin, etc.)"
  - "Exchange Accounts (Binance, Coinbase, Kraken, etc.)"
type: single_select
```

Choosing on-chain wallets leads to Step OC-1, and choosing exchange accounts leads to Step EX-1.